Renaming a Claude Managed Agents deployment (a configured instance of an agent) does not require resending its whole configuration. A body with a single field is enough, because omitted fields are preserved:

```json
{"name": "Daily order report"}
```

This works because every body parameter is optional on the beta Update Deployment endpoint, `POST /v1/deployments/{deployment_id}`. Besides `name`, the request can carry `agent`, `async_tools`, `budget`, `description`, `environment_id`, `initial_events`, `metadata`, `resources`, `schedule` or `vault_ids`.